Fields, variants or names that exist in generated code are sometimes repeated in a list written by hand, and a member can be left out of that list. Where such an omission would cause a bug in the Anthropic SDK for Ruby, the list needs a tripwire test to catch it; without one, a reviewer reports the list as Important. The rule appears in REVIEW.md in anthropics/anthropic-sdk-ruby.